**Style question. I like declaring variables in the narrowest scope, so why would the accumulator sit outside the `try` when streaming Claude with the Anthropic Java SDK?**

It sits outside because it is needed after the `try` ends. The try-with-resources block holds the `StreamResponse`, while the `MessageAccumulator`, which assembles the final `Message` from the events, has to stay in scope for the line that follows the block:

```java
MessageAccumulator accumulator = MessageAccumulator.create();
try (StreamResponse<RawMessageStreamEvent> streamResponse = client.messages().createStreaming(params)) {
    streamResponse.stream().forEach(accumulator::accumulate);
}
Message message = accumulator.message();
```

Declaring it first lets you call `accumulator.message()` once the block is done and the stream has been fully read. The timing matters, since that method throws unless the stream was read to its end.